An office manager is buying laptops for two executives who hold frequent one-on-one video calls, and she wants to know what hardware and connection the sharpest picture demands.

For Group HD in Zoom Meetings, which is the meetings product and not the SDK, the HD video resolution guide in the partner-built Zoom plugin for Claude (anthropics/knowledge-work-plugins repository) gives separate figures per resolution. At 720p, a CPU that meets the minimum specs is enough, with 1.5 Mbps of bandwidth. At 1080p, the CPU must be an i7 Quad Core or better, and the bandwidth requirement doubles to 3.0 Mbps.

If the executives need 1080p, she should order machines with at least an i7 Quad Core processor and confirm 3.0 Mbps on their connections. For 720p, minimum-spec machines and 1.5 Mbps suffice.